**Q: Reviewing a pull request from Claude Fable 5: comments that just describe the next line, and a description with headings on headings. Did we misconfigure something?**

Probably not. When nothing in the prompt steers it, Claude Fable 5 can elaborate beyond what a task needs, especially at higher settings of effort, the control that trades intelligence against latency and cost. You've met two of the typical patterns: comments narrating what the next line does and heavily structured PR descriptions. Two others are surveying options it won't pursue and explaining root causes at length. There's no need for four separate bans, because one short brevity instruction is as effective as listing each pattern. Ask it to lead with the outcome and to drop details that wouldn't change what the reader does next.